Claude Fable 5.2 (`claude-fable-5-2`) is the most capable model on Claude Platform. It is built for demanding reasoning and long-horizon agentic work. Anthropic also suggests it when a developer's evals, meaning their own tests of model output, still fall short on Claude Opus 5.6 at higher effort. Pricing is $8 per input MTok and $40 per output MTok, with MTok standing for one million tokens.